Every 5 minutes, Anthropic's re:Invent 2025 coding agent demo looks on GitHub for approved issues and stale sessions, a cron job handled by `issue-poller.yml`. Starting the work takes an approval check, a lock and a call to `invoke_agent.py` that invokes an AWS Bedrock AgentCore session, steps performed by `agent-builder.yml`, a `workflow_dispatch` workflow that the poller triggers. Closing an issue halts the running session through `stop-agent-on-close.yml`. Together they are three of the 5 GitHub Actions workflows in riv2025-long-horizon-coding-agent-demo.